# KYC Screener: questions and answers for a platform team

**What is it?** KYC Screener, slug `kyc-screener`, is a managed-agent template in Anthropic's `anthropics/financial-services` GitHub repository. It parses onboarding documents, runs them through the rules engine, performs sanctions and PEP (politically exposed person) screening, and flags gaps.

**Does it make the final call on risk?** No. The agent recommends a risk rating, and the compliance officer decides.

**How does it relate to the Cowork plugin with the same name?** The two share one source. Agents in this repository ship both as a Cowork plugin that analysts install and as a Claude Managed Agent template that a platform team deploys behind its own workflow engine. For this agent, the directory `managed-agent-cookbooks/kyc-screener` is the Managed Agent cookbook for `POST /v1/agents`.

**What has to be set before deployment?** Two environment variables are exported first, `ANTHROPIC_API_KEY` and `SCREENING_MCP_URL`. The deploy script is then run from the template's directory:

```bash
export ANTHROPIC_API_KEY=sk-ant-...
export SCREENING_MCP_URL=...
../../scripts/deploy-managed-agent.sh kyc-screener
```

**Which part of the agent reaches the screening connector?** The tier called `rules-engine` / Orchestrator has it, with read-only access. That tier works with four tools: `Read`, `Grep`, `Glob` and `Agent`.

**Does that tier handle the onboarding documents?** It does not. The template treats onboarding documents as untrusted, and `rules-engine` / Orchestrator is one of the tiers that does not touch them.